The `ttlMs` time-to-live in the Model Context Protocol (MCP), specification version 2026-07-28, leaves clients two kinds of discretion. A client MAY re-fetch before the TTL expires when it has reason to believe the data changed, for example after a tool call returns an unexpected error saying the method was not found or the parameters were invalid. A client MAY also serve a stale response when re-fetching fails, as with network issues or server downtime.